"75% faster" is the headline figure Anthropic's case study gives for preparing a routine quote for review. Assembly by an advisor used to take 20 to 30 minutes, and a quote was instead ready for the advisor to review in about 5. The result came from an early pilot covering a few programs and 300 to 400 quotes a month. Behind it were Claude automations, spanning supplier platforms and internal systems, built by sales operations at World Wide Technology (WWT).